Showing `claude-opus-5-6` a local JPEG by reference takes two steps in Python. First the picture is opened in `"rb"` mode and uploaded; then the returned `file_upload.id` goes into an image block with source type `file`, which is passed to `client.messages.create`. The upload call is the Files API method `client.files.upload`. File sources are not offered on Amazon Bedrock or Claude Models on Google Cloud (Google managed).

```python
client = anthropic.Anthropic()

with open("vision-example.jpg", "rb") as f:
    file_upload = client.files.upload(file=("vision-example.jpg", f, "image/jpeg"))

image_block = {"type": "image", "source": {"type": "file", "file_id": file_upload.id}}
message = client.messages.create(
    model="claude-opus-5-6",
    max_tokens=1024,
    messages=[{"role": "user", "content": [image_block, {"type": "text", "text": "Describe this image."}]}],
)
print(message.content)
```